**A response that stays out of the history**

Claude requests a server tool or an MCP connector tool, and the response ends before any result for that call appears. An application running async tools on the Claude Messages API would send the response back if it were paused (`pause_turn`), or answer its calls if it stopped for `tool_use`. For every other ending it does neither, and the next request's `messages` omits that response. The example to plan for is a `server_tool_use` or `mcp_tool_use` block with no result in a response whose `stop_reason` is `max_tokens`.